A Create Bundle Credential request in the beta Claude Tag API (`POST /v1/organizations/claude_tag/bundles/{bundle_id}/credentials`) can be sent again after a timeout or a 5xx error. If the credential was stored, the repeated request returns status 409. A client that never received a clear answer to its first attempt can therefore resend the request and read 409 as a sign that the credential was stored.